Complex agents and coding were the two areas that Anthropic singled out for a model released at the end of September 2025. The company called it its best model for both, and added that across most tasks it had the highest intelligence. That assessment was made on September 29, 2025, the launch date of the model it described: Claude Sonnet 4.5.